**Request headers of Create Skill**

The Claude API's beta Create Skill endpoint, `POST /v1/skills`, lists three request headers, and each one is optional. `anthropic-version` takes a string, such as `2026-10-21`. `anthropic-beta` takes an array of AnthropicBeta values. `anthropic-workspace-id` takes a string; a request made on Claude Platform on AWS, for example, sets it to the value of `$ANTHROPIC_AWS_WORKSPACE_ID`.

```bash
-H 'anthropic-version: 2026-10-21' \
-H "anthropic-workspace-id: $ANTHROPIC_AWS_WORKSPACE_ID"
```